# Worked example: checking vendor invoices in one task

Priya keeps vendor invoices in a Vendors folder on her laptop, receives bills in Gmail, and wants to know each vendor's current prices. The Claude desktop app can handle all of this as a single task, because it draws on local files, connectors (links to tools such as email), and the web together.

**Folder.** From the message box she adds the Vendors folder and allows Claude to edit its files. Nothing has to be uploaded or dragged in, since Claude reads what it needs from the folder and saves its finished work back to it.

**Browser.** In Settings she makes the built-in browser her preferred browser. This is a panel inside the desktop app, next to the task, with its own tabs and history.

**Request.** With her email connector in place, she writes: "Compare the invoices in my Vendors folder against the bills in Gmail, then check each vendor's website for current pricing."

**Permissions.** The first time Claude acts on each vendor's site, Priya can allow it once, allow it always for that site, or deny it. In Auto mode, Claude would act on most sites without asking first. She watches Claude open and read pages in the panel while her own Chrome remains hers to use.

**Stepping away.** The task continues after she closes the window, and she can answer its questions from the mobile app or the web. Because it uses a folder and the browser on her laptop, the laptop has to stay on and awake with the desktop app open. She turns on Keep computer awake, which prevents idle sleep though the display may still turn off, and she leaves the lid open because closing it would put the laptop to sleep.

Folder tasks can later run on a schedule.